**Describing failed API requests to Claude in TypeScript**

Failed requests come in two forms: the server answers with an error status, or something throws because of a network error or invalid JSON. A custom tool written with the TypeScript Claude Agent SDK can turn each into readable text for Claude. The first is caught with an `if (!response.ok)` check after `fetch`, the second with a `try/catch` around the handler body. In both places, the `tool()` handler returns a text block together with `isError: true`.

```typescript
// inside try, after fetch
if (!response.ok) {
  return {
    content: [{ type: "text", text: `API error: ${response.status} ${response.statusText}` }],
    isError: true
  };
}
```

```typescript
// inside catch (error)
return {
  content: [
    {
      type: "text",
      text: `Failed to fetch data: ${error instanceof Error ? error.message : String(error)}`
    }
  ],
  isError: true
};
```